The pricing method for Anthropic's internal agentic-coding benchmark mirrors the metering of a customer's organization on the Claude Platform and uses list prices throughout. Every request in the agent loop is split in two, using the runs' own usage records: the prior prompt is charged as a cache read, and the new tokens are charged as a 5-minute cache write. Calls to an advisor, the second model that the working model consults, are handled differently. They use no cache, so each is priced from its recorded tokens.